Evidence collection and write-ups should never limit how fast humans can decide during a security incident, according to Anthropic. People keep the decisions on containment, disclosure and customer comms. Note-taking, artifact capture, parallel investigation tracks, and drafts of the postmortem and root-cause analysis go to models while the incident is active. Anthropic sets out this division in "Preparing your security program for AI-accelerated offense," under the advice to automate the bookkeeping around incidents.